**Retiring the spreadsheet that tracks which vulnerabilities got patched**

Ingrid, an engineering manager, keeps a sheet of known security bugs and updates it by hand after each release. Twice now, a bug she had ticked off came back unnoticed.

Claude Security, in beta for Claude Enterprise accounts on Claude.ai, handles both the fix and the tracking. An engineer clicks "Fix" on a finding, and Claude Code opens to fix that specific vulnerability. If the organization hasn't enabled Claude Code in the cloud, the engineer copies a prompt into their own Claude Code instead.

Status then follows the code. Claude compares open findings with the code that changed and marks them fixed when the fix lands. Returning bugs are covered as well: a finding marked fixed reopens automatically if Claude later finds the same issue again.